Forty scientists at a gene therapy startup keep asking their operations director, Lena, when Claude will be able to answer questions about their Benchling experiments. Lena is the Organization Owner of the company's Claude Team plan, so adding the Benchling connector falls to her. The same steps apply to Organization Owners on Enterprise plans:

1. Navigate to Admin settings > Connectors.
2. Click "Browse connectors".
3. Click "Benchling".
4. Click "Add to your team".
5. Click the link provided to get a Server URL from Benchling.
6. Paste the Server URL into the field provided.
7. Click "Continue".

The connector links Claude to Benchling R&D platform data. The startup qualifies only if its Benchling tenant has Benchling AI (Deep Research) and remote MCP enabled and it has V3 API access, including the AI Agents endpoint.